**Why Claude Code may refuse to approve a call under review**

Approving a call from the review tab of `/permissions` requires that the whole call be readable. If the user can't read it in full, for instance because the terminal is too short to display it, Claude Code refuses the approval. The rule dates from version 2.1.314, the release in which that review tab was renamed Recently blocked.